A chess-analysis companion on the Claude API does much of its evaluation in thinking blocks. The developer wants summaries of long sessions to follow a custom prompt, and worries that customizing it will hide the earlier reasoning from whatever writes the summary.

On-demand compaction (beta `compact-2026-09-04`), requested with `"compaction": {"type": "summarize"}`, fits this need. Its summarizer reads the whole conversation, earlier thinking included, whether or not custom `instructions` are supplied.

Threshold compaction, another form of compaction, behaves differently. With custom instructions on models with preserved thinking (models whose thinking blocks are checked against the conversation before them), it leaves earlier thinking out.

The developer can therefore supply `instructions` on an on-demand request and still have the earlier evaluation read. Those instructions replace the server's summarization prompt whole, so they need to ask for text only and no tool call.